Receiving event callbacks from the Zoom Video SDK for Windows requires registering a listener on the `IZoomVideoSDK` object. The Zoom plugin's Windows API reference, in anthropics/knowledge-work-plugins, shows registration as `addListener(IZoomVideoSDKDelegate* listener)` and unregistration as `removeListener(IZoomVideoSDKDelegate* listener)`. The return type is `void` in both cases, so there is no error code to check. The listener's type, `IZoomVideoSDKDelegate`, is the SDK's callback interface. In this example, `sdk` is an `IZoomVideoSDK*` and `listener` is an `IZoomVideoSDKDelegate*`.

```cpp
sdk->addListener(listener);
// ...
sdk->removeListener(listener);
```